A new paralegal assumes that the deadline-tracking tool will also write the letter to the agency, recommend whether to send it and report on what the agency does next. The `comments` skill in the regulatory-legal plugin of Anthropic's claude-for-legal repository states three limits that correct this. It does not draft the comment letter, which is a separate attorney task. It does not make the filing decision; it tracks the decision, and the attorney makes it. It also does not monitor post-comment activity, because the tracker's job is done once a decision is filed. To follow the rulemaking from that point, the paralegal uses a different skill in the same plugin:

```
/regulatory-legal:reg-feed-watcher
```